After making three useful charts in a chat with Claude, a supply chain planner wants to see them side by side with a short written overview. He also wonders whether the combined view will show up in Sisense tomorrow for his team.

Sisense MCP, the connector between Claude and Sisense analytics, handles the first wish. He can build a dashboard from charts in the chat, or open an existing dashboard instead. Either one can then be filtered or given an AI summary.

The answer to his second question is no. Dashboards in Sisense MCP are drafts in the chat and are never saved to Sisense. His team won't find the new dashboard there, and filtering an opened dashboard leaves the saved one alone, since the connector never creates, edits or deletes dashboards in Sisense.